**Should my Managed Agents client execute every tool call event it receives, or only some?**

Only custom tool calls that are allowed. The TypeScript reference loop for Claude Managed Agents (beta, `@anthropic-ai/sdk` 1.19.0 or later) looks up the state that it tracked for the call and falls back to the call's `evaluated_permission`:

```typescript
const state = states.get(call.id) ?? call.evaluated_permission;
if (state === "ask") return confirm;
if (call.type !== "agent.custom_tool_use" || state === "deny" || state === "closed") return;
if (state === "allow") return run;
return () => Promise.reject(new Error(`Not running ${call.id}: its permission is ${state}`));
```

`confirm` prompts for approval and `run` executes the tool. An `ask` state prompts for any tool type, but `run` is reached only by an `agent.custom_tool_use` call in the `allow` state. Denied and closed calls are skipped. A custom tool call with any other permission value raises an error and isn't run.